**Finding the company's official setup**

On his first day, recruiter Ben is told to use the company's standard interview-prep setup in Claude. He checks Shared with you in Customize and finds it empty.

He is looking for an organization-managed plugin. A Claude plugin bundles skills, connectors and sub-agents. On Team and Enterprise plans, an owner can distribute plugins across the organization through plugin marketplaces, or approve plugins that users publish to the organization library. These are different from plugins a colleague shares, which show up under Shared with you.

Available organization plugins show up on the Discover tab, so Ben opens Customize, goes to Plugins, opens Discover, selects the plugin and clicks "Add." He can't edit it afterward. Members can't edit organization-managed plugins, which keeps shared tooling consistent across the team.